Teams using Claude Models on Google Cloud (Anthropic managed) can balance thoroughness against token use whether they send Messages API requests or run Managed Agents. Both APIs cover one set of eighteen models: Claude Mythos 5.2, 5.1 and 5; Claude Fable 5.2, 5.1 and 5; Claude Opus 5.6, 5.5, 5, 4.8, 4.7, 4.6 and 4.5; Claude Sonnet 5.6, 5.5, 5 and 4.6; and Claude Haiku 5.5. This setting is named effort, written as `output_config.effort` in a request or as `effort` on the agent's model object.